**Q: Claude Sonnet 5 vs Claude Sonnet 5.5: same price? Same token counts? Can I still call 5.5?**

You can; Claude Sonnet 5.5 is the previous Sonnet and is still served. As the successor to Claude Sonnet 5 it keeps the same prices, $2 input and $10 output per million tokens (MTok), except that cache reads cost $0.10 per MTok. The tokenizer is the same as Claude Sonnet 5's, so identical text counts the same. Context is 1M tokens and max output is 128K. Adaptive thinking is on by default on Claude Sonnet 5.5, and effort defaults to `high`. The effort levels were recalibrated, so recheck any level you tuned on Claude Sonnet 5.